Herogen, the autonomous software delivery agent at Delivery Hero, was producing more than 100 merged pull requests per day when the Claude case study on the company was written. Delivery Hero put that at about 9% of all its PRs, with only about 15% of its engineers using the agent so far. Rodrigue Schäfer, Vice President of Platform, noted that the daily volume is what a typical engineer produces in an entire year.